**Q: How do I see whether the ext-apps pin and the Cloudflare template in mcp-server-dev still hold up?**

The `versions.md` file in Anthropic's mcp-server-dev plugin supplies a command for each:

```bash
# ext-apps latest
npm view @modelcontextprotocol/ext-apps version

# CF template still exists
gh api repos/cloudflare/ai/contents/demos/remote-mcp-authless/src/index.ts --jq '.sha'
```

The `npm view` command shows the latest version of `@modelcontextprotocol/ext-apps`, which you can compare with the plugin's CDN pin of 1.2.2. The `gh api` command requests `src/index.ts` from the `demos/remote-mcp-authless` template in the `cloudflare/ai` repository and extracts its `.sha` field, which confirms that the template still exists. The template path is cited in the plugin's `deploy-cloudflare-workers.md` reference. Both pins were last verified in 2026-03.